A medical editor finds a 28-word evidence sentence next to a 34-word one and must decide which to break up. The report style guide for the clinical-trial-forecast skill, in Anthropic's anthropics/life-sciences repository, settles it with hard limits. No sentence may exceed 30 words, so the longer one is split. A section's mean sentence must stay under 22 words. A semicolon may join two clauses, never three, and no parenthetical aside may run longer than eight words. A list of more than three items, such as countries, dates or trials, becomes a sub-bullet list or a table. The guide also has softer targets of 12–22 words per sentence and 18–30 words per evidence sentence, but the limits take precedence. The 28-word sentence may therefore still need trimming if it pushes the section's mean too high.